Consider a workspace with Anthropic Human Review, Anthropic's check of automated safety findings, turned off. It is reached directly on Claude Platform rather than via a cloud provider, and it uses Enterprise Frontier Safeguards for the organization's own use rather than as an offering to customers. If it also has a user profile attached, it fails the third of three required conditions, so Claude Managed Agents won't run sessions in it. Running them from a workspace with the review on removes the restriction.